**Questions and answers: tokens, tokenizers, and ranked feedback in Claude**

*What happens to text sent to Claude?*
Text arrives as a series of characters and is encoded into a series of tokens, the smallest units of a language model, which the model then processes. Someone working at the text level usually never sees them. They matter once you examine exactly what goes into and comes out of the model.

*Why are tokens not all the same size?*
Each size has a benefit. Larger tokens improve data efficiency during both inference and pretraining, so they are used when possible. Smaller tokens let a model cope with words that are uncommon or that it has never seen. The tokenization method chosen can affect performance, vocabulary size, and the handling of out-of-vocabulary words.

*Do all Claude models split text the same way?*
No. Claude Mythos Preview and Claude 4.7 and later models have a newer tokenizer, and the same text comes out to approximately 30 percent more tokens on them than on earlier models.

*What was done after pretraining to make Claude helpful?*
One technique was reinforcement learning from human feedback (RLHF), which Claude was trained with to become a more helpful assistant. RLHF aligns a pretrained model's behavior with human preferences, for example better instruction following or more chatbot-like behavior.

*What form does the human feedback in RLHF take?*
People rank two or more example texts. Reinforcement learning then pushes the model toward outputs similar to the ones ranked higher.